**Briefing: Hiring Analytics Through the Gem Plugin for Claude**

*What it is.* Gem is a plugin listed in the Claude marketplace on claude.com. It lets users access, analyze, and manage their Gem recruiting data from inside Claude.

*What the listing claims.* The link between the two products is called the Gem MCP. Gem's listing says that with it, "you can query hiring analytics, pull applications, rediscover past talent, and take bulk actions in natural language." Hiring analytics comes first among those four capabilities.

*Which tools cover analytics and reporting.* Eight of the Gem MCP's tools fall in this area, and their names sort them by the object they concern.

- Metrics have two tools, `get_metrics_catalog` and `query_metrics`.
- Saved reports have one, `get_saved_report`.
- Dashboards have two, `get_dashboard` and `save_dashboard`.
- Widgets have three, `get_widget`, `save_widget` and `delete_widget`.

*Patterns worth noting.* Among all the tools that Gem lists, `query_metrics` is the only one whose name starts with `query_`, and `delete_widget` is the only one whose name starts with `delete_`. Dashboards and widgets both have a get tool and a save tool, but the list includes a delete tool for widgets alone. Saved reports appear only under a get tool, with no save or delete tool listed beside `get_saved_report`. Widgets have more tools than any other object in the analytics and reporting group.